To keep your MCP server's OpenTelemetry spans beneath the Claude API's spans, take the parent context from the incoming MCP request. Look in `params._meta` for the W3C `traceparent` that the Claude API supplies on requests such as `tools/call`. For a tool call, the span identified there is the MCP client span, so spans that your server creates from it become its children. The technique works for servers connected with the Messages API's MCP connector or the Managed Agents MCP connector.